**`description`, `target` and `suspicious`**

`description`, `target` and `suspicious` are the fields of `summary.json`, the header file for one variant (the baseline or a round's version) in the `/claude-api hillclimb` loop for Claude-powered apps.

```json
{ "description": "Enable web_search tool",
  "target": "system_prompt",
  "suspicious": "val lift not replicated on a second seed" }
```

`description` states the change. `target` names what it touched and takes one of `system_prompt`, `skill`, `tools` or `code`. `suspicious` notes a doubtful result. Any of the three may be omitted, and aggregate stats do not belong in the file.